A schedule that a teammate paused, edited, or archived after a backup reverts to its backed-up form when self-hosted Claude Managed Agents is restored, and it runs that way. To prevent this with a backup from release 0.20.0 or later, pause every scheduled deployment while the server is down, and keep the returned list of paused IDs. On Docker Compose, run this update of the `deployments` table in the old release's Compose directory:

```bash
docker compose exec -T postgres sh -c 'psql -U "$POSTGRES_USER" -d "$POSTGRES_DB" \
    -c "UPDATE deployments SET paused = TRUE, next_run_at = NULL WHERE archived_at IS NULL AND NOT paused RETURNING id"'
```